Setting up a dedicated machine to run agent sandboxes, Olu asks which secrets must live on it and what each could do if leaked. The claude-quickstarts NVIDIA OpenShell demo uses three credentials with three different reaches.

The org credential, from `ant auth login` or `ANTHROPIC_API_KEY`, runs `ant apply` and creates sessions. The sandbox host does not need it, and `start.sh` removes it from the poller's environment.

The environment key remains on the host, in `.env`, the poller and the first lines of `on-work.sh`. Whoever holds it can claim any session queued to that environment and act as its worker.

Each sandbox gets only a token issued for its own single session.